Dmitri's script edits the named access set that Claude uses in a game studio's QA channel on Slack. To be safe, it resends the name, the summary and Claude's working notes on every run, even when only the name changes. He also wonders how to blank out an outdated summary.

The access set is a Claude Tag Bundle, and the resending is unnecessary. Update Bundle (`POST /v1/organizations/claude_tag/bundles/{bundle_id}`, in the Claude API's beta Claude Tag organization API) is a partial update. The body parameters `display_name`, `description` and `instructions` are all optional, and a field left out stays unchanged. To clear `description` or `instructions`, he sends null or an empty string.

This body renames the Bundle, clears the description, and leaves the instructions alone:

```json
{
  "display_name": "QA Team",
  "description": null
}
```